**Q: Want a reviewer subagent that looks but doesn't touch. Claude Agent SDK. Which tools?**

Give it `Read`, `Grep`, and `Glob` in the `tools` field of its definition:

```python
tools=["Read", "Grep", "Glob"]
```

TypeScript takes the same list as `tools: ["Read", "Grep", "Glob"]`. The list leaves out Edit, Write, and Bash, so the subagent can examine code but can't modify files or run commands. That suits a code reviewer or an architecture analyzer.

Two things undo the restriction. Omitting `tools` entirely grants every tool available to subagents, and enabling `memory` on the subagent adds Read, Write, and Edit to the tools you listed.